# Worked example: one Claude Code hook, five situations

A developer on Claude Code v2.1.295 or later adds a `PreToolUse` hook, which runs before a tool call, to `.claude/settings.json`. It passes each Bash call through a project script and blocks the command when that script fails:

```json
{"hooks": {"PreToolUse": [{"matcher": "Bash", "hooks": [{"type": "command", "command": "node", "args": ["${CLAUDE_PROJECT_DIR}/.claude/hooks/check-command.js"], "onFailure": "block"}]}]}}
```

In each situation below, she asks Claude to run `ls`.

**The script doesn't exist.** Claude Code blocks the call and reports an error like this one, with node's output trimmed to a line:

```text
PreToolUse:Bash hook error: [node ${CLAUDE_PROJECT_DIR}/.claude/hooks/check-command.js]: failed; blocking because onFailure is "block"
Error: Cannot find module '/path/to/project/.claude/hooks/check-command.js'
```

Had she left `onFailure` out, the missing file would be only a non-blocking error and `ls` would run. Leaving the script missing is a simple way to confirm the setting works.

**The script hangs.** Reaching the hook's `timeout` is a failure, so the call is blocked and the error says `timed out` where it said `failed`. Timeouts on `PreToolUse` work differently if you use Code Mode.

**The script emits bad JSON.** JSON output that can't be parsed, or that parses but fails schema validation, is a failure. The call is blocked.

**The script prints `checked` and exits 0.** Plain-text stdout from a command hook isn't a failure, so `onFailure` doesn't block anything.

**She makes the hook `async`.** Background command hooks, which set `async` or `asyncRewake`, aren't affected by `onFailure`, so the field no longer has any effect on this hook.